Suppose a Windows app should run computer vision on a single participant's video while the rest of the Zoom meeting displays as usual. Similar needs include moving one person into a custom-rendered pop-out window, or keeping an SDK-drawn main window while raw frames feed a watermarked recording. In each case the pixels and custom effects are needed only for chosen users, and that is the scope of raw access this design provides. The Meeting SDK (Windows) skill in the partner-built Zoom plugin files these cases under the hybrid approach of the Zoom Meeting SDK.